# Porting notes: moving the Linked billing token refresh off `httpx2`

Anthropic's Python sample for refreshing a Linked billing customer's OAuth tokens (Claude Platform OAuth, in beta) uses `httpx2`, which comes with the Anthropic SDK. A rewrite for another HTTP client needs to preserve these five behaviors.

**The request.** POST a JSON body with five fields to `https://auth.claude.com/v1/oauth/token`:

```python
request = {
    "grant_type": "refresh_token",
    "refresh_token": tokens.refresh_token,
    "client_id": CLIENT_ID,
    "client_assertion_type": JWT_BEARER,
    "client_assertion": client_assertion(),
}
```

`CLIENT_ID` is your app's `clid_` ID, and `JWT_BEARER` is `"urn:ietf:params:oauth:client-assertion-type:jwt-bearer"`. The client assertion is the JWT that authenticates your app, read from the file named by `CLIENT_ASSERTION_FILE` whenever a request is built.

**Separate timeouts.** `httpx2.Timeout(10, connect=2)` allows 2 seconds to connect and 10 for an answer. The 4-second deadline for a second request has to remain under that read timeout.

**The exception split.** On the first request, a connect error or connect timeout means the token never left the process. Every other `httpx2.TransportError` makes the refresh "lost": it might have taken effect. Map your client's exceptions onto those two groups.

**The status split.** Nothing below 500 is lost. From 500 up, everything is lost except a `503` with both a `retry-after` header and top-level `"type": "error"`, which is a refusal.

**Tolerant body parsing.** The checks for `"type": "error"` and `"error": "invalid_grant"` go through a helper that cannot fail on a non-JSON answer:

```python
def error_body(response: httpx2.Response) -> dict:
    try:
        body = response.json()
    except ValueError:
        return {}
    return body if isinstance(body, dict) else {}
```

Keep both clocks as well. `int(time.time())`, taken before the send, is the base that `expires_in` and `refresh_token_expires_in` are added to, and `time.monotonic()` times the second-request deadline.